# Budget memo: evidence for forecasting prompt caching savings

**To:** whoever forecasts Claude API spend for a multi-turn agent.

**Subject:** what discount to expect from prompt caching, which bills a repeated prompt prefix at the model's cache-read price instead of its input price.

Anthropic's figures come from one job that triages 20 issues per session.

| Model | Without caching | With caching | Saving | Method |
| --- | --- | --- | --- | --- |
| Claude Sonnet 5 | $3.36 USD | $0.57 USD | 83% | Run off and on, three runs each, August 19, 2026 |
| Claude Sonnet 5.5 | $3.70 USD | $0.51 USD | 86% (factor of 7.3) | Re-priced tokens, list prices of October 12, 2026 |
| Claude Opus 5.5, `medium` effort | $6.93 USD | $1.02 USD | 85% (factor of 6.8) | Re-priced tokens |

Three cautions apply.

1. Only the first row ran with caching actually off. The other two take recorded sessions that used the 5-minute cache with no pauses and bill every input token at the input price for comparison.
2. The saving depends on each model's cache-read price. Claude Sonnet 5.5's 40-request sessions would save 82% at its launch price of $0.20 USD per million tokens, so the lower read price explains its lead over Claude Sonnet 5.
3. Real traffic varies in how much it reads from the cache. In first-party Claude API usage for the 14 days ending August 23, 2026, agent loops that used caching read a median 84.2% of input tokens from the cache, with the upper quartile at 91.7%. The top decile reached 95.9% or more for coding, and 94.2% to 94.8% for support, research, data and other agents. These are shares of tokens, not percentages saved.